A supervising analyst tries to trace a margin figure and an executive's quote in a draft note and cannot find where either came from. The citations checklist in the earnings-analysis skill's best-practices guide, part of the earnings-reviewer plugin in Anthropic's anthropics/financial-services repository, is marked mandatory and covers both gaps.

Every number in an earnings update needs a source, and missing citations are listed as a common mistake. Each figure cites a specific document name and date. Each table has a specific document reference. Page numbers or slide numbers are given where applicable, and key statistics carry footnotes that point to specific documents. Management quotes cite the speaker's name and the source document. She can return the draft asking for a footnote on the margin figure and for the speaker and document behind the quote.